**I'm writing enums for spend limit increase requests in the Claude API. Which states can a request be in, and are limits always monthly?**

Limits aren't only monthly. In the `SpendLimitIncreaseRequest` object, which the Claude API returns when you deny a spend limit increase request, `period` takes one of three values: `"daily"`, `"weekly"` or `"monthly"`.

The state of the request is in `status`, which also has three possible values: `"approved"`, `"denied"` or `"pending"`. The rejected state is spelled `"denied"`, so match on that exact string. The schema names for these two types are `SpendLimitPeriod` for `period` and `SpendLimitIncreaseRequestStatus` for `status`, which you can reuse as the names of your enums.